**Helper classes in `@anthropic-ai/sdk`**

Helper classes in the Anthropic SDK for TypeScript follow two conventions set out in the repository's CLAUDE.md. The first concerns exports: a helper class is re-exported from the resource that creates it. The second concerns arguments: a helper takes the resource ID as its first argument, which is the same order that the SDK's generated methods use.